**Replacing our existing ticket router with Claude. Need sample targets for accuracy and cost, please.**

Here is an example pair of thresholds for a support ticket classifier on the Claude API, such as one running `claude-haiku-5-5`:

* **Accuracy:** 95 percent, out of 100 tests.
* **Cost per classification:** a 50 percent reduction on average, across 100 tests, compared with your current routing method.

Accuracy here means that the intent Claude predicts matches the actual intent in the test case. The cost target is relative, so you need to know what your present router costs per ticket. Calculate Claude's side from the input and output tokens that each API call reports in its usage. Treat both figures as examples, and establish the thresholds that match your own requirements.